A label and a taint that share the key `cma.anthropic.com/sandbox-node` go on every Kubernetes node that runs self-hosted Claude Managed Agents sandboxes under `runc`, the standard container runtime:

```
label: cma.anthropic.com/sandbox-node=true
taint: cma.anthropic.com/sandbox-node=true:NoSchedule
```

The taint is what keeps other pods off the node. These nodes must be dedicated to sandboxes, with no other workloads. Under `runc`, agents' commands share the node's kernel, and a kernel flaw can hand an agent control of every pod there.